The migration to Claude Enterprise from Claude Desktop on third-party (3P) leaves out designs, decks, and the design systems that users added on the computer. A design system is a folder of brand files, such as colors, type, logos, and rules, that Claude uses for designs and slides. Before the move, admins should have users export to files the designs and decks that they need. The originals stay on the computer.